An HR onboarding bot has sixty tools, and a refactor set `defer_loading: true` on all of them. The Claude API now answers with a 400, because a request in which every tool is deferred is rejected.

There is one exception. The request is accepted if it sends the beta header `inline-tools-2026-09-15` and `messages` holds a `tool_addition` block, the block that adds a tool from an appended `role: "system"` message. Both conditions are required, and this route has a price: the first tool defined by value costs one full cache miss.

The better repair is to leave at least one non-deferred tool in `tools`. A tool search tool counts, which suits a bot with a large catalog: it stays non-deferred while the sixty others remain deferred. That avoids both the 400 and the cache miss.